A subscription-box company shows a spinner while Claude's script works through purchase history. The front-end developer needs to know when to stop it and which part of the reply belongs on screen.

With programmatic tool calling on the Claude API, Claude's code calls your tools from a code execution container (tool version `code_execution_20260120` or later). After the code completes, the final response contains a `code_execution_tool_result` block and then Claude's `text` answer, with `stop_reason` set to `"end_turn"`. The result block's `tool_use_id` points to the `server_tool_use` block that ran the code:

```json
{
  "content": [
    {
      "type": "code_execution_tool_result",
      "tool_use_id": "srvtoolu_abc123",
      "content": {
        "type": "code_execution_result",
        "stdout": "Top customer: C1",
        "stderr": "",
        "return_code": 0,
        "content": []
      }
    },
    {"type": "text", "text": "Customer C1 leads at $45,000."}
  ],
  "stop_reason": "end_turn"
}
```

Stop the spinner on `end_turn` and display the `text` block.